**Getting Claude Design projects under your organization's own key**

Work stored on the standalone Claude Design site might not be encrypted under an organization's own key, because that site doesn't support the feature. Moving a project to Claude changes this: it gets the same treatment as any artifact made in Claude. The feature is customer-managed encryption keys, or CMEK. Organizations that use CMEK have every kind of move available: one project, a list of projects, design systems, or all of it together.